DMCA §512(c)(3) sets a standard for how a takedown notice must point to the accused content: it requires "information reasonably sufficient to permit the service provider to locate the material." The takedown skill in the ip-legal plugin of Anthropic's claude-for-legal repository quotes this language in Step 2 of its send mode. Its guidance on meeting the standard is that URLs alone are usually enough, with the caution that they must be precise.